A developer who migrated from Claude Fable 5.1 may notice that Claude Fable 5.2 still deliberates even though the system prompt tells it not to. At `medium` effort and above, that is expected: wording such as "answer directly without deliberating" does not switch thinking off on Claude Fable 5.2, although the older model generally honored it. The fix is to take out these instructions to think less and turn down the effort level, the setting that governs how much the model thinks.